Porting a school bus routing backend from PHP to C#, a developer copies the line that checks whether the agent's tool call was permitted, and the name he used before does not match.

Claude Managed Agents (beta) reports the permission outcome of a tool call (`allow`, `ask` or `deny`) in a field named `evaluated_permission`. That spelling appears in events on the session stream:

```json
{
  "type": "agent.tool_use",
  "name": "bash",
  "evaluated_permission": "ask"
}
```

The excerpt above omits the event's other fields. Four languages spell the name differently. Java and PHP use `evaluatedPermission`, while C# and Go use `EvaluatedPermission`. For this port, the fix is to change `evaluatedPermission` to `EvaluatedPermission`. The meaning stays the same, and the application still checks the value before it runs any custom tool call.